At a small hosting company, the help-desk coordinator opens each pressing ticket email, applies a tag, stars it, and moves to the next. A developer wants to script both steps so that one click handles the batch.

The email-agent demo in anthropics/claude-agent-sdk-demos shows how, in its example action for urgent customer support mail. Actions are one-click operations in the chat whose TypeScript handler receives a `context` with email operations. After filtering the search results down to `urgentEmails`, the handler loops over them. It first adds the label `"URGENT"` with `context.addLabel` and then stars the message with `context.starEmail`:

```typescript
for (const email of urgentEmails) {
  await context.addLabel(email.message_id, "URGENT");
  await context.starEmail(email.message_id);
}
```

Both calls identify the email by its `message_id` and both are awaited, so each message is labeled and starred before the loop moves to the next one.